**Q: I'm new to Anthropic's Small Business plugin. Is there anything that shows how it works out a quarterly estimated tax payment from start to finish?**

Yes. The tax-season-organizer skill in the Small Business plugin, found in the GitHub repository anthropics/knowledge-work-plugins, includes a worked example. It features a made-up sole proprietor, Sarah, a freelance graphic designer who asks, "How much should I pay in estimated taxes for Q2?"

The example runs in four steps. First, the year-to-date profit and loss statement (P&L) is pulled from QuickBooks. Second, Sarah is asked about estimated payments she has already made. Third, the estimate is calculated. Fourth, a written summary is delivered to her, labeled for review by her accountant and marked "Not tax advice".